Two testers at a virtual book club startup each opened the app's video room and found themselves alone. Their developer, Lucía, had generated a fresh room name per user. In the Zoom Video SDK, the topic passed to `client.join()` is the session ID, as the Video SDK skill in the partner-built Zoom plugin (anthropics/knowledge-work-plugins) states. Participants who join with an identical `topic` string land in one session, and any string may serve as the topic.

```javascript
await client.join('my-custom-session-123', signature, 'User Name');

// Same topic, same session
await client.join('my-custom-session-123', signature, 'Another User');
```

The arguments are the topic, the signature (a JWT for authorization) and the user's name. Lucía's fix is to give every member of one club the same topic string.